Auth handling, pagination and rate limiting are all left to the developer when a Zoom integration is built on Zoom's OpenAPI specs; the Zoom plugin for Claude marks each one "Manual" in its OpenAPI reference in the anthropics/knowledge-work-plugins repository. The same comparison shows a library that manages tokens automatically, ships pagination helpers and includes retry logic for rate limits. This library is Zoom Rivet, Zoom's official API client.